A developer who wants to put authentication into an app while working in Claude can find a plugin for that job in the Claude marketplace. The plugin is Clerk, and its listing says it adds Clerk authentication to an app directly through Claude. Three areas appear in its tagline, which reads "Add authentication, organizations, and billing". The address of the listing is claude.com/marketplace/plugins/clerk.